**After I point our plugin marketplace at a new host using `expectedName`, what do users actually end up running? The old copies?**

They run what the new source provides. In Claude Desktop on 3P, once you've moved a marketplace correctly (every device on 3.6556.1 or later, unchanged marketplace and plugin names, and the old entry swapped in one configuration change for a new one with `expectedName` set to the marketplace `name`), users' plugins remain installed at the next sync. Each plugin then runs whatever the new source lists under that same name, so an `expense-policy` plugin becomes the new source's `expense-policy`.

The `installationPreference` that takes effect is the one on the new entry, so check its value before you deploy the change.